A training coordinator at a hospital network maintains many how-to guides in Scribe. She wonders which actions Claude has available for finding, opening and sharing them once the two are linked.

Scribe MCP, the Claude marketplace listing that connects Scribe to Claude, includes five tools with documents in their names:

```
search_documents
list_all_documents
read_document
show_document
update_document_sharing
```

Going by those names, `search_documents` and `list_all_documents` concern locating documents, `read_document` and `show_document` concern opening or displaying one, and `update_document_sharing` concerns a document's sharing. The listing says that Claude can search guides and documents with Scribe connected. It also says that the connection respects existing Scribe permissions, so Claude only sees the documents that are visible to the coordinator herself.